Ingrid expects `Esc` to remove a highlight, as it does in her other tools. In Claude Code the highlight stays, so she has been typing a throwaway character and deleting it just to make the selection go away.

She is using fullscreen rendering, a research preview in the Claude Code CLI, where `Esc` in the normal prompt view performs its usual action and keeps the selection. The keybinding action `selection:clear` is what she needs. It has no default binding, so no key triggers it until she assigns one.

Once a key is bound to `selection:clear`, pressing it clears the active selection. This holds even when the bound key is `Esc` or another key that would otherwise keep the selection, such as `PgUp`. Binding `Esc` to the action gives Ingrid the behavior she expects.